Claude for Financial Advisors is a plugin listed on the Claude marketplace. It gives financial advisors ready-to-run workflows in Claude Cowork, among them meeting preparation, portfolio reviews, prospect intake and compliance review of client-facing material. The workflows draw live data from the tools that the advisor's firm already uses, and they reach those tools through third-party connectors. The plugin is for financial professional use only.